After switching a call so that it returns the HTTP response, the developer of a crossword clue generator is holding headers and a request id but still needs Claude's actual reply. Her first idea is to parse the JSON body herself.

The Anthropic C# SDK does that step. A call through `WithRawResponse` gives the HTTP response, and awaiting `Deserialize()` on it produces the same typed object a normal call returns, here a `Message`. Declare the response with `using var`, and remember the `await` on `Deserialize()`.

```csharp
using System;
using System.Linq;
using Anthropic;
using Anthropic.Models.Messages;

AnthropicClient client = new();

using var response = await client.WithRawResponse.Messages.Create(new MessageCreateParams
{
    Model = "claude-opus-5-6",
    MaxTokens = 1024,
    Messages = [new UserMessageParam { Content = "Write a clue for LANTERN." }],
});

Message message = await response.Deserialize();
foreach (var text in message.Content.Select(b => b.Value).OfType<TextBlock>())
{
    Console.WriteLine(text.Text);
}
```